**Q: Why would `result.structuredContent?.temperature` stop compiling in my TypeScript MCP client? It used to be fine, and the server hasn't changed.**

The type changed, while the wire format did not. SEP-2106, the Model Context Protocol (MCP) proposal created on 2026-01-06, widens the TypeScript type of a tool result's `structuredContent` field:

```typescript
// before
structuredContent?: { [key: string]: unknown };
// after
structuredContent?: unknown;
```

TypeScript forbids property access on `unknown` without a narrowing guard (a runtime check that establishes the value's shape). Both `result.structuredContent?.temperature` and `result.structuredContent?.["city"] as string` therefore no longer type-check once an SDK adopts the new type. The proposal calls this a source-breaking change for typed consumers and makes it on purpose, because the old object type was wrong whenever a tool returned something other than an object.